# Code review: a stream handler that mixes up thinking and answer

A teammate submitted this loop for a Claude API message stream, opened with `client.messages.stream` in the Anthropic Python SDK. The request uses `claude-sonnet-5-5` with extended thinking, in which Claude's reasoning comes in its own content blocks, set to `thinking={"type": "adaptive", "display": "summarized"}`.

```python
current_content = ""
for event in stream:
    if event.type == "content_block_delta":
        current_content += event.delta.text
    elif event.type == "content_block_stop":
        print(current_content)
```

**Wrong field for reasoning.** Not every delta holds answer text. Reasoning travels in the same `content_block_delta` event type, but as a `thinking_delta` whose content is in `event.delta.thinking`. The `text_delta` kind is the one to read through `event.delta.text`. Branch on `event.delta.type` first.

**The buffer never empties.** Content from one block would run into the next. Set `current_content = ""` whenever `content_block_start` arrives.

**No record of the block's kind.** The start event exposes `event.content_block.type`, with values such as `thinking`, `redacted_thinking` and `text`. Saving it lets the stop branch know what just finished.

**Redacted thinking is ignored.** A `redacted_thinking` block is its own type, distinct from `thinking`. The Claude Cookbook's handler shows only a notice for it and no reasoning text.

**Nothing appears live.** Printing at the end of a block defeats streaming. Print each piece with `end=""` and `flush=True`, then append it.

The revised loop:

```python
current_block_type = None
current_content = ""
for event in stream:
    if event.type == "content_block_start":
        current_block_type = event.content_block.type
        current_content = ""
    elif event.type == "content_block_delta":
        if event.delta.type == "thinking_delta":
            print(event.delta.thinking, end="", flush=True)
            current_content += event.delta.thinking
        elif event.delta.type == "text_delta":
            print(event.delta.text, end="", flush=True)
            current_content += event.delta.text
    elif event.type == "content_block_stop":
        if current_block_type == "redacted_thinking":
            print("\n[Redacted thinking block]")
        current_block_type = None
```